**How should I split an in-meeting Zoom App between client and server? I've built web apps before but never one that Zoom hosts in its client.**

The Zoom plugin's In-Meeting Apps guide, in Anthropic's knowledge-work-plugins repository, lays out two halves. The frontend runs in Zoom's embedded browser and uses the `@zoom/appssdk` package, calling `zoomSdk.config()` and `zoomSdk.getMeetingContext()`. It reaches your server with an ordinary fetch, shown in the guide as `fetch('/api/data')`.

The backend is an Express/Node.js server with four jobs: OAuth token exchange, REST API calls, token storage (the guide names Redis) and business logic. In this layout the SDK calls belong to the embedded browser, while exchanging and storing tokens belongs to the server.